**Prompt caching and quadratic agent cost**

Prompt caching is the first cost lever to enable on the Claude API because of how agentic tasks are sent. By default, every turn carries the system prompt, the tool definitions and all earlier turns again, and without caching that repeated material is paid for at the input price each time. In a 40-turn task the first turn goes out 40 times. Total cost therefore climbs with roughly the square of the turn count.